The `slack_workspace` target type attaches a Claude Tag Bundle, a named set of access for Claude, to a whole Slack workspace. In the Python SDK it is passed to `client.beta.organization.claude_tag.bundles.targets.create` with the Bundle's `capp_` ID and a `slack_workspace_id`. That value starts with `slws_` and comes from List Slack Workspaces. The Claude Tag API is a beta for Claude Enterprise organizations only.

```python
client = anthropic.Anthropic()

target = client.beta.organization.claude_tag.bundles.targets.create(
    "capp_011CZkZjLP1cWxj5EtMmdgbq",
    target={
        "type": "slack_workspace",
        "slack_workspace_id": "slws_011CZkZnWa7xPc3uJfZe5LgT",
    },
)
print(target.id)
```